Owen maintains a generic client library for his company's internal tools, and it insists on passing a cursor to fetch the "next batch" of any list. For the workspaces of a Claude API federation rule, he can never find a cursor value to pass along.

There is none to find. The List Federation Rule Workspaces endpoint (`GET /v1/organizations/federation_rules/{federation_rule_id}/workspaces`) defines an optional `page` query parameter, an opaque cursor string taken from a previous response's `next_page`. On this endpoint `page` is accepted but has no effect, and `next_page` is always `null`, because every explicit workspace enablement arrives in a single response. Owen can have his library omit `page` for this call and treat the first response as the last one.